**Why Claude's shell commands can find a plugin's executables**

Executables shipped with a plugin become reachable from Claude's Bash commands because Claude Code extends the `PATH` of the Bash tool's shell with a folder from each enabled plugin. That folder is `bin/`. For commands issued through the PowerShell tool, the result depends on the sandbox: a sandboxed PowerShell command doesn't get the plugins' `bin/` directories on its `PATH`, while one running outside the sandbox does.